**Post-incident review: a TypeScript queue worker that looped on Compliance API errors**

A worker that processed resources through the Claude Compliance API kept re-queuing items that could not succeed. Its failure handler, written around a `fetch` response, was this:

```typescript
async function onFailure(res: Response): Promise<"drop" | "requeue"> {
  const body = await res.json();
  if (body.error.message.includes("not found")) return "drop";
  return "requeue";
}
```

**Finding 1: the branch depended on wording.** The handler tested for a phrase in `error.message`. Messages are stable enough for runbooks but might be reworded over time. The HTTP status and `error.type` are part of the API contract, and the handler should have matched on them.

**Finding 2: 404s were re-queued whenever the phrase was absent.** A 404 Not Found is usually not worth another attempt. If its message names a resource, the resource has usually been deleted or never existed, and the item should leave the queue. Some 404s mean something else, so a rule that drops all of them is too coarse.

**Finding 3: 409s repeated without change.** A 409 Conflict reports that the request conflicts with the resource's current state. The conflict has to be resolved, such as by detaching child resources, before a retry makes sense.

**Finding 4: 500s were retried blindly.** Whether a 500 Internal Server Error should be retried depends on the `x-should-retry` response header, which the handler never read.

**Corrective action.** The handler now collects the needed values before it decides anything:

```typescript
const status = res.status;
const type = body.error.type;
const shouldRetry = res.headers.get("x-should-retry");
```

A 409 goes to a hold list until its conflict is cleared.